**Q: New to this. What do I type in Claude Code to start from one of the claude.ai artifact templates, and what if I just want a plain file?**

Name the template or describe what you want in ordinary language, such as "write this plan up as a doc for the team" or "make a shared task spreadsheet". Claude picks the matching template, fills it from your request and from what the session already has, and gives you the link. To get a file instead of a template artifact, name the format, such as `.csv`. Templates need a session where artifacts are available, and on Team and Enterprise plans the template must be turned on for your organization.